A founder building AI for accountants is deciding whether to train a custom model or build on existing ones. Spellbook, which reviews contracts with Claude, tried fine-tuning early and abandoned it, betting on the engineering around foundation models. "Most of the value we add is in the harness that goes around the models," said CEO Scott Stevenson; the harness is the software Spellbook builds around the models it calls. Much of that work goes to surviving Microsoft Word, whose formatting specification runs over 5,000 pages of comments, section numbering, and tables. Stevenson gave the reason for that investment: "If you mess up a lawyer's document formatting at all, they just won't use the product."